**Q: Why does `models` come back as `null` on some rows from the Claude Rate Limits API? My lookup code crashes on them.**

Only `model_group` entries fill in that field, and every other group type returns `null`. On a `model_group` entry, `models` lists each model ID and alias that counts against the group's limits, which makes it the way to find the group for any model string. Guard against the null case in Python:

```python
client = anthropic.Anthropic()

for entry in client.organization.rate_limits.list():
    if entry.models and "claude-opus-5-6" in entry.models:
        for limit in entry.limits:
            print(limit.type, limit.value)
```

Match on `models` rather than on the group's label, since an entry can cover models that its `display_name` doesn't name.